**Q: I run month-end reviews and spend a lot of time looking through card activity and hunting for receipts. Am I right that the Pliant connector lets me do both from Claude?**

Yes, both are covered. Pliant is a corporate card and spend management platform, and its connector for Claude has a Spending area and a Receipts area. Spending lets you explore transactions, account activity and spending trends. Receipts lets you find receipts, and it also gives you your Pliant receipt-inbox address when you ask for it. The condition is access: according to Pliant's listing in the Claude marketplace, Claude only accesses data permitted by your Pliant role, so your review reaches only what that role allows.